**Q: I've always switched scenarios with nested IFs in every projection row. How does the dcf-model skill handle Bear/Base/Bull switching?**

Anthropic's dcf-model skill (financial-services repository) tells Claude not to scatter nested IF formulas through the model. It calls for a consolidation column, which pulls values from the appropriate scenario block using INDEX or OFFSET. The recommended pattern is:

```
=INDEX(B10:D10, 1, $B$6)
```

Here `B10:D10` holds the Bear/Base/Bull values, `1` is the row offset, and `$B$6` is the case selector cell, set to 1, 2 or 3. All projections then reference the consolidation column. Year 1 revenue, for example, is:

```
=D29*(1+$E$10)
```

`$E$10` is the consolidation column's value for Year 1 growth. According to the skill, centralizing the scenario logic makes the model easier to audit and maintain.